Most developers who use the TypeScript Agent SDK don't have to install Claude Code as a separate step. The reason is that the SDK bundles a native Claude Code binary for the platform it is installed on. That binary is delivered as an optional dependency with a platform-specific name, for example `@anthropic-ai/claude-agent-sdk-darwin-arm64`. It is present only when the package manager actually installs optional dependencies.